**Retiring a home-made page cleaner in a concert finder**

To tell users about upcoming shows, a concert-finding assistant on the Claude API reads venue websites. Each page arrives wrapped in navigation bars, newsletter prompts and sponsor lists. The developer has started writing per-site stripping rules and finds that they break whenever a venue redesigns.

For fetched web pages, the matching lever on Claude Platform is dynamic filtering in the web fetch tool. It keeps page boilerplate out of Claude's context, so that material is not carried as input tokens.

Two checks go with adopting it. The token-counting endpoint rejects requests containing server tools, so billed input for such a request is read from a small paid call with `max_tokens: 1`. And since less input does not automatically mean a cheaper task, the developer should confirm on an eval that show dates are still found at a lower cost per answer.